Only ad-hoc commands were hit by the broken `agentcore` CLI in the Long-Horizon Coding Agent demo, because the project's Makefile targets (`make deploy-infra`, `make update-runtime-env` and others) go through the AWS CLI already. For creating, updating or inspecting an AgentCore runtime by hand, the demo's `LEARNINGS.md` says to skip `agentcore` and call the AWS CLI directly. The subcommands are `create-agent-runtime`, `update-agent-runtime` and `get-agent-runtime`, all under `aws bedrock-agentcore-control`:

```bash
aws bedrock-agentcore-control get-agent-runtime ...
```